**10,000+ product descriptions: does the Claude Cookbook Pinecone example embed them one by one or all at once?**

Neither. The February 2024 Python notebook on retrieval-augmented generation with Pinecone works in batches of 100. The `batch_size` variable controls how many embeddings are created and inserted into the Pinecone index at once.

```python
descriptions = df["text"].tolist()
batch_size = 100  # how many embeddings we create and insert at once

for i in tqdm(range(0, len(descriptions), batch_size)):
    i_end = min(len(descriptions), i + batch_size)
    descriptions_batch = descriptions[i:i_end]
```

`df` is the DataFrame of Amazon products and `tqdm` is imported from `tqdm.auto`. Each slice is embedded through the Voyage client `vo` with `vo.embed(descriptions_batch, model="voyage-2", input_type="document")`. The stored descriptions use `input_type="document"`, and each batch is upserted to Pinecone before the loop moves on.